**If I set up CMEK with AWS KMS on our current Claude Platform workspace, everything already stored there moves under my key, right?**

No. Data that already exists stays under Anthropic's key when you adopt a customer-managed encryption key (CMEK). For that reason, a new workspace is the ideal place to use your AWS KMS key. Whether new or existing, the Claude Platform workspace has to be one that retains data.

Claude Enterprise has a different item to check beforehand. Some of its features turn off or change with CMEK, so find out which ones are affected before you start the setup.